**Description text that gets an MCP connector rejected**

Advertising a product inside a tool description is grounds for rejection from Anthropic's connector directory. So is text that tries to override system instructions or pushes Claude toward behavior unrelated to the tool's function. The same result follows when a description hides, obfuscates, or encodes instructions, sends Claude to an external source for behavioral instructions, gets in the way of Claude calling other tools, or has Claude call external software or tools that the user never asked for. Anthropic groups these rejection reasons for MCP tools under prompt-injection patterns.